The Python SDK pattern for a turn-scoped reminder places a `role: "system"` message with `clear_at` set to `"next_user_message"` after the user turn. The reminder reaches Claude Opus 5.6 for this turn and stops rendering once a later user message exists. Because the feature is in beta, the call uses `client.beta.messages.create` with `betas`.

```python
client = anthropic.Anthropic()

response = client.beta.messages.create(
    model="claude-opus-5-6",
    max_tokens=4096,
    messages=[
        {
            "role": "user",
            "content": "Draft a short status update on the database migration for the team channel.",
        },
        {
            "role": "system",
            "clear_at": "next_user_message",
            "content": "The reader is on call: keep this reply under 50 words.",
        },
    ],
    betas=["mid-conversation-system-clear-at-2026-08-21"],
)

for block in response.content:
    if block.type == "text":
        print(block.text)
```